**Multi-expression `sed` update for plugin settings files**

The plugin-settings skill, part of the plugin-dev toolkit for Claude Code in `anthropics/claude-plugins-official`, updates several YAML frontmatter fields of a `.claude/plugin-name.local.md` file with a single `sed` call. Each field gets its own `-e` expression. The output goes to a temp file named `"${FILE}.tmp.$$"`, and `mv` then replaces the original.

```bash
TEMP_FILE="${FILE}.tmp.$$"

sed -e "s/^iteration: .*/iteration: $NEXT_ITERATION/" \
    -e "s/^pr_number: .*/pr_number: $PR_NUMBER/" \
    -e "s/^status: .*/status: $NEW_STATUS/" \
    "$FILE" > "$TEMP_FILE"

mv "$TEMP_FILE" "$FILE"
```